Hoping to speed up meeting prep, an engineer adapting the workflow for her firm considers moving the risk analysis into the same batch as all the other data pulls.

The `/pre-meeting` skill in Anthropic's Claude for Financial Advisors plugin keeps it out of that batch on purpose. The data pulls that come before it, such as email and the plan snapshot, are dispatched in one message as read-only `source-extract` subagents. Portfolio analytics and risk (BlackRock Advisor Center, for example) is run by Claude itself, in the same turn, once the parallel pull is back.

The skill gives three reasons. The analytics step needs the holdings that the portfolio or custodial pull returned, it can ask the advisor questions, and it can save a portfolio. A read-only subagent does none of those. Handed this work, it returns `PARTIAL` with the analytics silently missing.